**I have a Claude Desktop .pkg saved from a while back. Can I push it over whatever our Macs are running now? An installer overwrites the app anyway, right?**

It doesn't when the installed app is newer. macOS leaves a newer Claude Desktop untouched, so the `.pkg` you deploy over an existing install has to be at least as new as the app already on that Mac. Claude Desktop updates itself by default, so the Macs in your third-party (3P) deployment may have moved past your saved package. Compare the two version numbers before you deploy. If your goal is to stop administrator prompts for standard users, the `.pkg` also has to be version 7.37095.0 or later.